Your organization type determines where you turn on or edit an IP allowlist (beta). With Claude Enterprise, go to claude.ai, open **Organization settings**, and choose **Organization and access**; the direct link is https://claude.ai/admin-settings/organization#ip-allowlist. With Claude Platform, the list is managed in the Claude Console on the Security page, which is at https://platform.claude.com/settings/security.